**Worked example: one agency, two brands, one conversation**

Consider an agency that runs two client brands on Agility CMS, which its Claude marketplace listing calls a headless content management system for teams wanting marketers in control and developers unblocked. Each brand has its own Agility instance under the agency's one account. An editor adds the Agility CMS connector, an MCP server that gives an AI assistant tools for working in those instances.

1. **Signing in.** The editor authenticates through OAuth 2.0 with an existing Agility account. The server inherits that account's permissions and cannot escalate beyond them. A colleague with read-only access would remain read-only through the assistant.

2. **Getting oriented.** The editor asks what is available. Discovery and lookup tools for this stage include `get_available_instances`, `get_current_user`, `get_locales`, `get_containers`, `get_sitemaps`, `get_sitemap`, `get_page` and `get_page_models`.

3. **Auditing the first brand.** The editor requests an audit of cross-locale content, one of the uses that the listing suggests.

4. **Switching brands.** The server works across multiple instances under one account, so the editor moves to the second brand without starting a new conversation. The listing names agencies and multi-brand enterprises as the users of this context switching.

5. **Drafting a landing page.** The editor supplies a brief and asks for a landing page composed from it, another suggested use. For images, the media tools are `list_media`, `initialize_media_upload` and `delete_media`.

The listing proposes four further jobs: scaffolding content models from a spec, generating TypeScript types from a schema, migrating spreadsheets into product catalogs, and building a Next.js site together with its content models in a single conversation.